**I'm new to running a site. If we join an NIH-affiliated study, I assume only our sponsor gets to look at participant charts. Is that right?**

No, access is wider than the sponsor. Section 10.1.9 of the NIH/FDA clinical trial protocol template, which ships with the clinical-trial-protocol skill in Anthropic's anthropics/healthcare repository, says that each site in an NIH-sponsored or NIH-affiliated study will permit authorized representatives of the NIH, the sponsor and regulatory agencies to examine clinical records. They may also copy the records when applicable law permits it. The stated purposes are quality assurance reviews, audits, and evaluation of the study's safety, progress and data validity. The template asks the protocol to describe who will have access to records.